A pull request that arrives already "green" has passed the continuous integration pipeline, which acts as attestation that the change satisfies testing, linting and static analysis standards. CircleCI delivers such pull requests through a closed loop that begins with a task written in natural language. Claude produces a fix, the fix is validated by CircleCI pipelines, and a pipeline failure sends Claude back for another attempt. The agent that runs this loop is Chunk.